**`stop_reason: "refusal"` on Claude Sonnet 5.6**

In a Messages API response, `stop_reason: "refusal"` signals that Claude Sonnet 5.6 refused the request. The model's safety classifiers can refuse requests that earlier models answer, so code should test this value before it reads the content. The response fragment to look for is:

```json
{ "stop_reason": "refusal" }
```

The accompanying `stop_details` field can name the refusal category. It is spelled `stopDetails` in the Java and PHP SDKs and `StopDetails` in the C# and Go SDKs. For developers who opt in to default fallback, that category determines which model retries the request.